Linked billing, part of the Claude Platform OAuth beta, issues every linked customer a credential of their own. That credential is an OAuth access token able to bill one customer and no other. It suits code outside your full control that calls Claude for a single customer, such as an agent's sandbox or a single-tenant deployment, because a bug or leak there can charge only that customer. Claude Platform OAuth is a prerelease Beta Service. Its endpoints, parameters and behavior can change during the beta, and it might not be suitable for production use.